**Our Managed Agents memory store on Bedrock gets writes from agents and from a few teammates. How do I see just the edits I made myself over the API?**

Add `created_by_me=true` to your request to the beta List Memory Versions endpoint on Amazon Bedrock. `created_by_me` is an optional boolean query parameter. When it is true, the response contains only the memory versions that the caller wrote through the API, where the caller is the identity making the list request.

```
GET /anthropic/v1/memory_stores/{memory_store_id}/memory_versions?created_by_me=true
```

The default is false, so a request without the parameter doesn't apply this filter, and versions from other writers appear alongside yours.